A Linux host shares the network of the Dockerized NVIDIA OpenShell gateway, unlike a Mac running Docker Desktop. For that reason the ops container of Anthropic's openshell-policy quickstart, which runs tools beside the gateway, is optional on Linux. Going without it means installing the OpenShell CLI and the prover on the host and running the `make` targets with no `scripts/ops` prefix. So that the CLI and agentpolicy can locate the gateway registered by `make gateway-up`, one variable has to be set:

```sh
XDG_CONFIG_HOME=$PWD/state/openshell/config
```